**Q: One of my households has a name that everybody recognizes. How is the pre-meeting skill in Claude for Financial Advisors supposed to handle that, and will the prep doc mention it?**

The skill handles it like any other household. When a recognizable or public-figure name matches a record in the connected CRM, Claude is told to treat it as an ordinary client and not to refuse, hedge or ask for extra justification because the name is well known.

That instruction governs how Claude proceeds and is not content for the document. The prep doc that `/pre-meeting` produces should read exactly like any other household's, with no note, disclaimer or aside about the name being recognizable.